A script that Tomás wrote to set up new workspaces keeps failing at one step: putting a machine identity into the workspace. He is sending the organization's Admin API key and can't see what is wrong with it.

The key is the cause. The Claude API's Create Service Account Workspace Member endpoint, `POST /v1/organizations/workspaces/{workspace_id}/service_accounts`, does not accept Admin API keys. It requires an OAuth access token with the `org:admin` scope, and there are two ways to get one. The first is to log in with this command:

```bash
ant auth login --scope org:admin
```

The second is a workload identity federation rule. Whichever route Tomás picks, his script sends the resulting token in the `Authorization: Bearer` header in place of the Admin API key.